**Does the model upgrade skill guess the scope for Managed Agents code?**

*Nervous question. Our repo is Claude Managed Agents code, not Messages API calls. If I only say which model I want, does it assume everything?*

It assumes nothing. A `/claude-api migrate` prompt that names just the target model has an unclear scope, and the `claude-api` skill responds by asking before it edits any code. You pick one of three answers: the entire working directory, a subdirectory, or a list of files. The surface makes no difference here, because code for Claude Managed Agents (beta) gets the same question as Messages API code. Naming the scope up front, as in "everything under src/", supplies the answer in advance.